Marcus maintains firmware for an electronics maker. Building his project takes a particular compiler, a vendor SDK and a command-line tool his team wrote itself, and he does not want each coding-agent session to begin without them.

Customizability is the benefit of Claude Code self-hosted environments that answers him. A self-hosted environment runs Claude Code sessions on infrastructure the organization provides, so the organization decides what is installed there. It can pre-install compilers, SDKs and internal CLIs in its environment so that every session starts ready to build. For Marcus, that means putting the compiler, the SDK and the in-house tool into the environment ahead of time. Anthropic listed customizability among the key reasons organizations in its preview program chose self-hosted environments.